**Manual prompt caching: the case for using it**

Manual prompt caching in the Claude API means adding `cache_control` to specific content blocks, and its purpose is fine-grained control. It is the right pick when a developer needs to say precisely which blocks carry the setting. Without that need, the recommended route is automatic caching, a single top-level `cache_control` that spares the work of annotating blocks one at a time. A manually marked system block looks like this in Python:

```python
response = client.messages.create(
    model="claude-opus-5-6",
    max_tokens=16000,
    system=[{
        "type": "text",
        "text": "You are an expert on this large document...",
        "cache_control": {"type": "ephemeral"}
    }],
    messages=[{"role": "user", "content": "Summarize the key points"}]
)
```